**Organization policy messages about plugin servers**

"Your organization’s policy may not allow `<server-name>` to run." in Claude Desktop on 3P (third-party) calls for two checks on a plugin's remote MCP server: that the plugin server lists (`allowedPluginMcpServers` and `deniedPluginMcpServers`) allow it, and that its entry is valid.

"Disabled by your organization" and "Your organization’s policy doesn’t allow `<server-name>` to run." call for a different check: whether `allowedPluginMcpServers` is an empty list.